**Calling a file `vault.yaml` is not enough**

Agents, environments, memory stores and deployments can be recognized from how their filenames begin, but vaults are the exception in the Anthropic CLI. A file named `vault.yaml` that sits next to an agent definition, for example, does not become a Managed Agents vault on the strength of its name when `ant apply` syncs it. There are two ways to get it recognized: move it directly into the `vaults/` directory, or leave it where it is and give it the top-level declaration `type: vault`.